If a retry after a Claude refusal shows no `usage.fallback_credit` object, look at which beta was sent. Four betas add fallback credit token fields to a refusal, and both the first request and the retry must carry one, matching or not. Three of them stop at the token fields: `server-side-fallback-2026-06-01`, `fallback-credit-2026-06-01` and `server-side-fallback-2026-07-01`, the last of which Amazon Bedrock and Claude Models on Google Cloud (Google managed) answer with a 400 error. The one that also supplies the object form and the outcome is `fallback-credit-2026-07-01`.